Exam season drives a tutoring company's workload, and the operations team wants to see which dates in November 2026 pushed up the cost of each subject's claude.ai project. A monthly total hides that. One extra parameter on the Usage and Cost Analytics API request, `time_bucket_width` set to `1d`, produces separate rows for each day:

```python
rows = client.beta.organization.analytics.cost.list(
    starting_at="2026-11-01T00:00:00Z",
    ending_at="2026-12-01T00:00:00Z",
    group_by=["claude_project_id"],
    time_bucket_width="1d",
    limit=1000,
)
```

In this Python SDK call, `client` is `anthropic.Anthropic()`. The setting works the same way for a report grouped by project tag. A daily report can span up to 31 days. Buckets shorter than a day, and other dimensions, come under separate limits on grouping by project or project tag. The groupings are in beta for Claude Enterprise organizations with access to project tags.